**My streamed tool call to write a long file just ended in the middle of a string. What happened, and what are my options?**

Look at the response's stop reason first. A streamed response from the Claude Messages API can hit the `max_tokens` limit partway through a tool parameter, which leaves the `partial_json` fragments you collected adding up to incomplete JSON. If the stop reason is `max_tokens`, you have two choices: send the request again with a larger `max_tokens`, or repair the partial input you already hold. That decision is left to your client. Keep the parse of the accumulated string guarded as well, so a truncated parameter is caught before your code tries to use it.